A recurring transcript export is the recommended practice for scheduled task sessions in the Compliance API, which offers session endpoints to Claude Enterprise organizations. Run it on a regular schedule and include every transcript you must keep. The reason is that users may delete a task whenever they choose. Doing so deletes the sessions that the task's runs started, and the Compliance API has no way to recover them.